A bike-share operator is moving its rider help bot from Amazon Bedrock to Google Cloud. The bot logs each Messages API request through a function registered on the client, and the developer wonders whether the logging mechanism is supported after the move, or after a change of model.

That function is Anthropic SDK middleware: code that runs before a request is sent and after its response arrives. For the Messages API its status is Available, not beta, and it covers all models on seven platforms:

- Claude API
- Claude Platform on AWS
- Claude Models on Google Cloud (Anthropic managed)
- Claude Models on Google Cloud (Google managed)
- Amazon Bedrock
- Amazon Bedrock (bedrock-runtime)
- Microsoft Foundry

Both Google Cloud offerings appear, so either destination supports Messages API middleware. Managed Agents differs: middleware there is in beta and limited to the first three platforms above.